**Telling a tool request apart from a finished answer**

After the first Claude API call, an application that offered a tool must decide whether Claude has answered or is waiting for the tool to run. The Python calculator recipe in the Claude Cookbook (April 3, 2024) keeps the first response as final unless Claude signals a tool call. That signal is the value `"tool_use"` in the response's `stop_reason` field.

```python
if message.stop_reason == "tool_use":
    tool_use = next(block for block in message.content if block.type == "tool_use")
    ...
else:
    response = message
```